**If we lock agents in Claude Code, do the built-in ones disappear?**

*Hi! We'd like to stop folks defining their own agents, but I'm nervous about losing the ones that ship with Claude Code, plus the ones we deploy ourselves.*

Both survive. Put `"agents"` in the `strictPluginOnlyCustomization` array, which only managed settings can hold:

```json
{
  "strictPluginOnlyCustomization": ["agents"]
}
```

Claude Code then stops loading agents from `~/.claude/agents/`, from `.claude/agents/`, and from directories added with `--add-dir`. It continues to load built-in agents, agents in the managed policy directory, and agents that plugins provide. The plugin exception is skills-directory plugins, meaning plugin folders under `~/.claude/skills/` or `.claude/skills/`, whose agents don't load under the lock.